Designers at a greeting-card company produce many draft files in their chats, and a developer writes a tidy-up script meant to discard the rejected drafts one at a time. The plan assumes that any file with an identifier can be removed individually.

In the Compliance API, that assumption fails for one kind of ID. A chat message's `generated_files` array holds IDs in two forms, `claude_gen_file_...` and `claude_file_...`. A file with a `claude_gen_file_...` ID cannot be deleted on its own. Sending such an ID to the file endpoints (`/v1/compliance/apps/chats/files/*`) returns a 400 `invalid_request_error` beginning `Invalid claude_file_id format`, and retrying changes nothing.

The script should set these IDs aside before it attempts anything, as in this Python check:

```python
not_deletable_alone = file_id.startswith("claude_gen_file_")
```

Content and metadata for those drafts remain readable through the generated-file endpoints, `/v1/compliance/apps/chats/generated-files/*`.